# Questions and answers: data retention for structured outputs and strict tool use

**What are structured outputs?**
They are a Claude API feature in which a request carries a JSON schema and Claude's response conforms to it. The schema is therefore one more piece of data that travels with the request, alongside the prompt.

**Is the feature eligible for zero data retention?**
Its zero data retention (ZDR) eligibility is qualified. Your prompts are not stored, and neither are Claude's outputs. Restrictions apply to Covered Models.

**What is cached?**
The JSON schema is cached, and it is the only item that is.

**How long does the cached schema last?**
It is kept for up to 24 hours since last use. The period is counted from the most recent use of the schema, not from the first time it was sent.

**Do tools with `strict: true` follow different terms?**
No. Strict tool use, which is turned on by setting `strict: true` on a tool, goes through the same grammar pipeline as structured outputs. The same terms therefore cover it: no storage of prompts or outputs, and caching of the JSON schema alone for at most 24 hours after it was last used.

**What does this mean for a feedback classifier?**
Suppose a request asks Claude to classify "Great product, but the delivery was slow." Subject to the Covered Models restrictions, the comment in the prompt and the classification in the response are not stored. The schema that describes the output fields is the part that is cached.